**How much detail about the process should I expect before approving a hillclimb?**

*Experienced with evals, new to `/claude-api hillclimb`. Do I get a full design doc?*

You get one short approach paragraph saying how the loop of changing your Claude app and rerunning the eval will go. A typical example touches four points:

1. **The cycle.** A fresh analyzer reads the train traces (transcripts of the cases used for iterating) and proposes one change. The change is applied, the full set is rerun, and a status table is posted.
2. **What earns a round.** Only changes large enough to show above the eval's noise floor.
3. **First levers.** Tool descriptions, the system prompt and `effort`.
4. **A cap.** The example says 8 rounds max.

The 8 is illustrative; how many rounds to run is your call.